**Q: I'm adding skills support to my MCP server. Where is the official spec text?**

The official specification of the Skills extension for the Model Context Protocol (MCP) is published on GitHub in the modelcontextprotocol/ext-skills repository, at the path `specification/beta/skills.mdx`:

```
https://github.com/modelcontextprotocol/ext-skills/blob/main/specification/beta/skills.mdx
```

An overview of the extension is also available on the MCP website. The extension's identifier is `io.modelcontextprotocol/skills`. It came from the proposal SEP-2640, which is Final and was merged on September 13, 2026. The Skills Over MCP Working Group maintains and evolves the extension, and it tracks changes in a decision log kept in the same repository.